`web_search` and `web_fetch` calls made by a roster agent (an agent that a coordinator delegates to) in a Claude Managed Agents multiagent session (beta) are checked against several sets of domain lists. Each call must satisfy the agent's own `allowed_domains` and `blocked_domains`, the lists of every agent that called it, and the coordinator's current lists. The layers only narrow access. A subagent configured with generous lists still ends up with no more of the web than its callers are permitted.